**Streaming through the client-side refusal fallback middleware**

The client-side refusal fallback middleware, a beta feature of the Claude SDKs, retries a refused Create a Message call on fallback models that you list. On a streaming request, it adds the fallback model's events to the stream that is already open. Your code receives a single `message_start`, then a `fallback` block at each handover from one model to the next. The final `message_delta` carries `usage.iterations`.